# Design note: two installs per language in Claude Code code intelligence

Language support in Claude Code terminal sessions is split between a code intelligence plugin and a language server binary, the program that analyzes the code. Setup follows that split in three ordered steps: put the binary on your machine, add the plugin from Anthropic's official plugin marketplace, and then verify that the server starts.

**The binaries come from each language's own ecosystem.** Swift's `sourcekit-lsp`, used by `swift-lsp`, is included with the Swift toolchain. `csharp-lsp` launches `csharp-ls`, a .NET tool, and `clangd-lsp` launches `clangd` for C and C++. Among scripting languages, `php-lsp` depends on `intelephense` from npm, and `ruby-lsp` depends on a gem that is also called `ruby-lsp`. Lua offers several routes: `lua-language-server`, which `lua-lsp` needs, can come from Homebrew, from a Linux package manager or from its releases page.

**The plugins come from one marketplace but two maintainers.** Anthropic maintains the plugins for C/C++, C#, Go, Java, Kotlin, Lua, PHP, Python, Ruby, Rust, Swift, and TypeScript and JavaScript. The Liquid plugin, `liquid-lsp`, is the exception: Shopify maintains it, the official marketplace lists it, and it uses the `shopify` binary from the Shopify CLI.

**Consequence for setup.** Installing a plugin is only the middle step. A team that adds `csharp-lsp` still has to install `csharp-ls` on each machine, and the final check is what shows that both halves are in place.